A retail chain keeps its Claude work in several organizations, one of which runs a shelf-restocking forecast assistant. While stepping through setup after approval, the admin notices that this organization never appears as something to link. The screen gives no explanation, and she considers moving the assistant elsewhere as a workaround.

For Enterprise Frontier Safeguards (EFS, in beta) on Claude Platform, the right step is to contact Anthropic support. That applies when the setup prompts in the Verification Portal, Anthropic's site for applying to programs, leave out an organization that the company needs to link and give no reason.

The gap matters because an organization can't use EFS until it is linked to the company in the portal. Instructions for reaching support are at https://support.claude.com/en/articles/9015913-how-to-get-support.